After launching a job on the Claude API several times, a QA tester named Lucía wants to look at those executions. She expects them to sit beneath the path of the thing that she launched and cannot find them there in the reference.

The Claude API beta gives deployment runs their own top-level path, `/v1/deployment_runs`, separate from `/v1/deployments`. Two requests read them:

```
GET /v1/deployment_runs                       List Deployment Runs
GET /v1/deployment_runs/{deployment_run_id}   Get Deployment Run
```

The first lists deployment runs, and the second gets a single run, where `{deployment_run_id}` is that run's ID. Neither path contains a deployment ID, and the name is written with an underscore between the two words. Lucía's confusion came from Run Deployment Now, which is nested under the deployment at `POST /v1/deployments/{deployment_id}/run`. Starting a run uses that nested path, while reading runs uses the top-level one.